**Replacing the Claude Code supervisor without ending background sessions**

Shutting down the supervisor, which is the host process for Claude Code background sessions, takes those sessions down too unless you ask otherwise. To keep them alive for the following supervisor to reconnect to, include `--keep-workers`. Your next `claude --bg` or `claude agents` brings up a new supervisor. The shutdown command is `claude daemon stop --any`, so the session-preserving form is `claude daemon stop --any --keep-workers`.